The Archive Federation Issuer endpoint of the Claude API, `POST /v1/organizations/federation_issuers/{federation_issuer_id}/archive`, rejects a request with HTTP 400 if any live federation rule still references the issuer. "Live" means the rule has not been archived. A single such rule is enough to block archiving of the federation issuer, which is the organization's registered external OIDC identity provider.